Whether an action is taken under a person's own access or under access an admin provisioned can hinge on the kind of Slack conversation where the request was made. That is how Claude Tag behaves, since tagging Claude in a channel and tagging it in a direct message lead to different credentials. Developers used to Claude Code should not assume the pattern they know carries over, because Claude Code works with the user's own credentials.